# Questions about Claude Code's `availableModels` list and the advisor

**What does `availableModels` cover?**
It restricts the models that users can select in four places: the main session, subagents, skills and the advisor. The value is an array of aliases or model IDs. Without the key, every model is available. This list allows only Sonnet and Haiku models:

```json
{
  "availableModels": ["sonnet", "haiku"]
}
```

**Where should an organization put it?**
User, project, local and managed settings all accept the key. Enforcement across an organization comes from deploying it in managed settings, where Claude Code checks `/model`, `--model` and the `model` key in developers' own files against the list.

**Is the Default option confined to the list?**
Not with prefix matching, which is the default mode. Default can resolve to an unlisted model unless `enforceAvailableModels` restricts it too.

**What is the advisor, and what values does its setting take?**
The advisor is a server-side tool that Claude can call, and `advisorModel` picks the model that answers. It is deprecated and turns off starting in January 2027. The key goes in any settings file and holds a string: `"fable"`, `"opus"` or `"sonnet"`, each resolving to Claude Code's current default version of that family, or a full ID such as `"claude-opus-5-5"`. An example is `{"advisorModel": "opus"}`.

**Which conditions narrow the advisor choice?**
The allowlist applies to it, the advisor must be at least as capable as the main model, and `"fable"` requires Fable access.